**Is Claude Pro a consumer service?**

*With "Pro" in the name, I always assumed Claude Pro was a business product and had nothing to do with the consumer terms. Am I wrong?*

Yes, that assumption is mistaken. Claude Pro is a subscription to one of Anthropic's consumer services. When Anthropic described the update to its Consumer Terms of Service that took effect on May 1, 2024, Claude Pro was the example it named. The update clarified how people can pay for and manage a subscription to consumer services "like Claude Pro" if they purchased that subscription via an app. The plan that the same announcement presented for businesses was a different one, the Team plan, which was new at the time.